While debugging a code review bot, an engineer opens a failed tool call and finds the MCP server's error message containing the text `[agent token removed]`. She had hoped to copy the token from there, or print it from the agent's shell.

Neither route works in self-hosted Claude Managed Agents. The agent identity token is the short-lived JWT that the Managed Agents server signs to name an agent on its MCP calls. Whether the MCP server entry uses `auth` or `agent_token_header`, the Managed Agents server doesn't hand that token to the model. It also withholds it from the worker, the component that runs the agent's shell and file tools.

The marker she saw appears when an MCP server repeats the token in an answer: the Managed Agents server substitutes `[agent token removed]`. This covers a simple echo only, and a split or re-encoded token isn't caught.